To have Claude Code study a problem and propose changes while leaving every file unedited, switch to the permission mode named Plan. Exploration is still possible there, since reads need no approval. If auto mode is available, the exploratory commands Claude wants to run are reviewed by the separate classifier model that auto mode uses, and the user sees no prompt for those that the classifier approves.